A real estate agent has signed off on the script for a short Instagram tour of a listing and hired a freelancer to cut the footage. Her materials are scattered across emails and folders, and the freelancer has asked what to use, what to deliver and how he will know that the job is finished.

Among the 12 instruction-only skills in Instagram Reels Skills - Automations.app, a plugin in the Claude marketplace, `reels-editor-handoff` covers this moment. It compiles the approved Reel script, shot list, assets, captions, sound, exports and acceptance tests into a practical editing handoff.

Each of the freelancer's questions has a place in that handoff. The script, shot list, assets, captions and sound say what to use, the exports say what to deliver, and the acceptance tests say how the finished edit will be checked.